**Decision guide: does "Beyond the basics with Claude Code" cover your question?**

The Code with Claude session titled "Beyond the basics with Claude Code" has four announced topics. According to its description on claude.com, these are the mechanics that set "real leverage" apart from basic Claude Code use. A reader can check a question against those topics to see whether it falls within the session's stated scope.

| If the question is about... | The matching topic | How the description words it |
|---|---|---|
| Running auto mode with safety in mind | Auto mode | "using auto mode safely" |
| Putting what a team knows into packaged form | Skills | "packaging team knowledge as skills" |
| Connecting tools to Claude Code | MCP | "wiring tools in with MCP" |
| Getting a CLAUDE.md file right | CLAUDE.md | "CLAUDE.md done well" |

Two of the topics come with a standard attached. CLAUDE.md is to be done well, and auto mode is to be used safely. The other two are described by the job that they perform: MCP is how tools get wired in, and skills are the form in which team knowledge gets packaged.

Someone who wants to connect tools and also capture a team's knowledge would find both concerns listed, the first under MCP and the second under skills. Someone whose concern is auto mode would find it listed with safe use as the stated focus.